# Reference card: where `httpx2` names replace `httpx` names in `anthropic` Python SDK 1.x

The `anthropic` Python SDK, the client library for the Claude API, sends its HTTP traffic through `httpx2` from version 1.x onward. `httpx2` is the maintained, API-compatible fork of `httpx`. The entries below are for a project that migrates by editing imports.

**Transport types.** A transport is the object that carries a request over the network for an HTTP client. The SDK no longer re-exports `anthropic.Transport`, nor `AsyncTransport` from `anthropic._types`. Write `httpx2.BaseTransport` or `httpx2.AsyncBaseTransport` instead.

**Proxy types.** `anthropic.ProxiesTypes` is gone, and so is `ProxiesDict` from `anthropic._types`. Use `httpx2.Proxy`, or pass the proxy as a URL string.

**Event hook arguments.** An event hook is a callable registered on the `http_client` you give the SDK. Under 1.x the `request` and `response` it receives are `httpx2` objects. They carry the same attributes as before, so a hook body that reads them stays as it is. Annotations and `isinstance` tests that mention `httpx.Request` or `httpx.Response` need the new module name.

**`cast_to` on low-level methods.** The `client.get/post/...` methods accept a `cast_to` argument. Where 0.x code wrote `cast_to=httpx.Response`, the 1.x counterpart is `httpx2.Response`, whose attributes are identical.

**Class names in checks and annotations.** Four names cover the objects the SDK hands back:

| 0.x name | 1.x name |
|---|---|
| `httpx.Response` | `httpx2.Response` |
| `httpx.Request` | `httpx2.Request` |
| `httpx.Headers` | `httpx2.Headers` |
| `httpx.URL` | `httpx2.URL` |